The model selector in a Claude chat, opened by clicking the model name next to the send button, lets a user change the model at any point in the chat. A new selection applies starting with Claude's next response, so the first reply after the switch comes from the newly chosen model.